**Claude for PowerPoint: availability**

Claude for PowerPoint is generally available on four Claude plans: Pro, Max, Team, and Enterprise. It can be used on the web, on Windows, and on Mac, with the condition that the version of PowerPoint is a supported one. Anthropic gave these availability details in the changelog entry announcing that the product builds slides in parallel.